**Checking on a Message Batch after losing its ID**

*My script created a batch with the Claude Message Batches API and crashed before saving anything. Is there any way to see how the batch is doing?*

Yes. You have two ways to watch a batch: the Claude Console, or the retrieval endpoint, `messages/batches/retrieve`. Polling through the endpoint requires the batch's `id`. That value comes back in the response when you create the batch, and you can also recover it by listing your batches. With the Python SDK:

```python
client = anthropic.Anthropic()

for message_batch in client.messages.batches.list(limit=20):
    print(message_batch)

message_batch = client.messages.batches.retrieve("msgbatch_01HkcTjaV5uDC8jWR4ZsDV8d")
print(message_batch.processing_status)
```

Find your batch in the listing, then pass its `id` to `retrieve` in place of the example ID.